**The `tenant` claim**

The `tenant` claim appears in every Claude Tag identity token and carries your organization ID. It is the same value that sits between `/org/` and `/agent/` in the subject prefix, `wimse://identity.anthropic.com/org/<your organization ID>/agent/`. When you connect an authorization server, the console displays it in the **Tenant ID for tokens** row of the **Set your authorization server to accept these values** card.